**The Permissions command in the Claude Code VS Code extension**

**Permissions** is an entry in the menu that appears when you type `/` in the prompt box, the input at the bottom of the chat panel. Select it to add a permission rule, such as an `ask` or `deny` rule for a tool. Editing `~/.claude/settings.json` is the other way to add one.

The extension reads its rules from the same places as the Claude Code CLI: your user, project, and local settings files, plus your organization's managed settings.